**Q: Cogent uses Claude just to investigate vulnerabilities, and everything after that is left out of scope, correct?**

No, the scope is wider. Anthropic's *The Founder's Playbook: Building an AI-Native Startup* describes Cogent as an applied AI lab building agents to automate critical enterprise security tasks. The startup uses Claude as the reasoning layer for those agents, and they automate three kinds of work: investigation, prioritization and remediation. In other words, they look into vulnerabilities, rank them and work on fixing them. The playbook says this automation runs across the full vulnerability lifecycle, so investigation is only one part of what Cogent's Claude-based agents cover.